**Q: I'm new to Claude plugins, and my team runs its popups and signup forms through Poptin. Is there anything that lets Claude work with them?**

Yes. The Claude marketplace lists a plugin called Pop Ups & Forms - Poptin, which is made by Poptin itself. It does two kinds of work. The first is analysis: it looks at how your popups and forms are performing. The second is management of the popups and forms that already exist in Poptin, and there it covers five actions. You can rename a popup or form, pause it, resume it, move it to another domain, or delete it. The marketplace listing has an Add to Claude button for adding the plugin.